**As a platform engineer, can I expose a second MCP server through our Claude Enterprise MCP tunnel on my own, or does someone in claude.ai need to be involved?**

Two pieces of work are needed, and one belongs to an Owner. On the infrastructure side, you add a route to the tunnel stack: a line of configuration that maps a name to the server's internal address. On the claude.ai side, someone with the Owner or Primary Owner role adds a custom connector for the server. Unless you hold one of those roles, plan on a handoff.

Look at the existing configuration before you start. When the server already has a route and lacks only a connector, skip the route work and have the Owner add the connector.